**Q: Coming from Bedrock to Microsoft Foundry with self-hosted Claude Managed Agents. Can I flip `fast_supported` on for Claude Opus 5.5 like before and toggle speed per agent?**

Don't carry that habit over. With the `foundry` provider, fast mode is a separate model instead of a switch on the standard one. For Claude Opus 5.5 that model is `claude-opus-5-5-fast`. Every request sent to it runs in fast mode and costs more than the standard price, so you choose the speed by choosing the model.

Setting `fast_supported` on the standard `claude-opus-5-5` model breaks things: every turn fails for agents that request fast mode.